**Token counting and output shaping: size control at both ends**

Token counting and output shaping limit size at opposite ends of a Claude API request. On the way in, token counting serves as an ingestion gate, a check applied to unbounded user-supplied input. On the way out, long visible responses are trimmed with three measures: an example that specifies the desired output shape, `max_tokens` kept as a backstop, and a stop-sequence sentinel, a marker string that allows an early exit.